**The agentic turn in Anthropic's audit example**

An agentic turn, also called an agentic loop, is everything Claude does in response to one user message that carries no tool results. A Claude API task budget (advisory, beta header `task-budgets-2026-03-13`) covers one such turn. Anthropic's example turn has three requests. Request 1 carries the user message, and requests 2 and 3 each resend the history with a tool result appended. The countdown never restarts along the way: it begins at 100,000 and ends near 95,000, then 88,200, then 81,000.